# Timeline of a setup session with `/law-student:cold-start-interview`

The law-student plugin, part of Anthropic's claude-for-legal repository on GitHub, has a setup skill that gives Claude this order of events.

**1. Preamble.** Claude is to show 3-4 short lines and nothing more. They state that `law-student` is for law students studying for class or the bar, and they send people working in another area to `/legal-builder-hub:related-skills-surfacer`.

**2. The fork.** The preamble ends by asking "Quick or full?" Two minutes covers year in school (1L/2L/3L/bar prep), current classes and, if applicable, the bar exam date. Fifteen minutes also covers the drill-me vs. explain-to-me learning style default, weak areas, flashcard subjects, past outlines, graded essays and old exams, and professor exam history drawn from uploads.

**3. Orientation.** After the student picks, Claude describes what the plugin maintains: a profile (classes, exam dates, weak areas, learning style), a study plan, per-subject outlines, flashcard buckets and a practice-exam log. Setup records study style, subjects and exam schedule in a plain-text file that the plugin reads every time, and all of it can be changed later.

**4. Questions and uploads.** When a question needs more than a quick tap, Claude says "This one needs a typed answer — I'll wait" and holds until the student responds. For syllabi, outlines, graded essays, old exams and MBE sets, the student may paste the contents, share a file path or say "skip for now." A skip is flagged as a gap in the practice profile, the configuration that the interview produces.

**5. Review before writing.** Claude lists each question that was skipped or answered with a placeholder, asks whether to fill any now or leave them, and waits. The skill forbids a profile with silent gaps.